# Timeline of one run: supplier-escape-to-alternate-source

The `supplier-escape-to-alternate-source` skill in Anthropic's Claude for Manufacturing plugin moves through four steps and leaves three timestamps along the way.

**Step 1, containment.** `ncr-writeup` records the nonconformance against its requirement, sizes the suspect quantity and assigns every part to one of the five containment locations. Parts found at or past a customer cause an escape notification to be drafted automatically against its contractual clock. The moment containment first places parts there, `ncr-writeup` writes `escape_detected_at` on `ncr.md`.

**Step 2, root cause.** `root-cause-capa` establishes the cause against the supplier rather than the process. The pointer is lot clustering, meaning that failures group by material lot and not by shift, operator or machine. When the supplier-caused flag is raised, `root-cause-capa` writes `determination_made_at` on `supplier-caused-flag.md`. The skill warns that this middle stamp tends to get dropped and is the only one that cannot be rebuilt later. So that a later reader does not assume it could be backfilled, Claude is told to print this line beside it on every run: "determination_made_at — the middle of the three; this cannot be reconstructed afterwards."

**Step 3, corrective action.** The action is recorded as an 8D report, and its D7 section addresses the system-level change.

**Step 4, the RFQ.** `supplier-quote-request` assembles the request for quotation for an alternate source. It holds the drawing and specification at the verified current revision, the demand picture, the quality clauses, the commercial terms and a response schedule that forces comparable bids. Under Gate 2, nothing leaves until a person releases it. When the package goes out, `supplier-quote-request` writes `rfq_issued_at` on its own sourcing record.